Getting a 400 error when a Claude API message thread request includes a conversation summary in a `compaction` block? One cause is a missing entry under `context_management`. Having already received the summary does not make the setting optional: any thread request with such a block in it needs the beta threshold compaction edit, `compact_20260112`. That includes the create request that starts a new thread from the summary, whose body includes this:

```json
"thread": { "type": "create" },
"context_management": {
  "edits": [{ "type": "compact_20260112", "pause_after_compaction": true }]
}
```